**Our internal MCP server wants a bearer token. Where does that go when a Claude Managed Agents session reaches it through an MCP tunnel?**

It goes in a vault, which holds credentials for the session. The tunnel carries traffic to the upstream MCP server but does not authenticate to it, so OAuth or bearer-token credentials are yours to supply. In the Claude Console's Create session dialog box, click **Connect** on the MCP server card and save the credential in a vault. If the card shows **Needs vault** instead, go to **Credential vaults** and add a vault holding a credential for the URL on the card's **Resolves to** line. For a server that requires no authentication, ignore both prompts. MCP tunnels on Claude Platform are in research preview.